Claude's in-conversation visuals, meaning the diagrams, charts, and interactive visuals it builds in a chat, exist to assist with the user's understanding. A diagram of how the steps of a process connect is an example of that purpose. These visuals are in beta on Claude web and desktop, and they are distinct from the photos and illustrations of image-generation tools, which Claude does not produce.